**How does Chrome DevTools MCP actually talk to the browser?**

It works through Puppeteer and the Chrome DevTools Protocol. According to its listing in the Claude marketplace, Chrome DevTools MCP uses those two technologies to give Claude "full DevTools capabilities" in a live Chrome browser. That description is the listing's own claim. The capabilities reach Claude as a set of 29 tools, which the listing groups under browser automation, performance profiling, network analysis and debugging. The plugin's marketplace identifier is chrome-devtools-mcp.